**Q: I'm a first-year analyst at an investment bank and I spend my nights on slides and spreadsheets. What can Claude for Financial Services actually build for someone like me?**

For investment bankers, Anthropic's Claude for Financial Services builds three main deliverables: pitch books, comps tables (tables that compare a company with its peers), and CIMs (confidential information memorandums). It does this directly in PowerPoint and Excel, so the work happens in those applications. Anthropic splits the roles this way: Claude assembles the analysis and handles the formatting, and the banker controls the narrative and the valuation calls. The story a pitch tells and the value it argues for stay with you and your team.